Sanjay oversees chatbots for five regional branches of a tutoring company. Before letting Claude manage them, he wants the exact names of the operations that touch the bots themselves, so he can recognize them when Claude uses one.

The Chatbase MCP server, Chatbase's official connector for Claude, lists these tools for agents, its term for the AI support bots:

```
chatbase_list_agents
chatbase_get_agent
chatbase_create_agent
chatbase_clone_agent
chatbase_update_agent
chatbase_update_agent_styles
chatbase_update_agent_auto_retrain
chatbase_delete_agent
chatbase_get_agent_analytics
```

They line up with what Chatbase says Claude can do in a workspace: create, clone and update support agents, and view per-agent analytics on conversations, sentiment, escalations and ratings. Sanjay should note that although `chatbase_delete_agent` is on the list, delete is off by default, and he chooses permissions per resource, with read-only access supported.